Before she calls a long-standing vendor about a defect, a purchasing lead wants to know how sure the investigators were. Was bad material far ahead of every other explanation, or did it barely edge out tool wear?

The claude-for-manufacturing plugin puts that answer in `competing_candidates`, a required list on the supplier-caused flag that `root-cause-capa` hands to `supplier-quote-request`. It records the other candidate causes and their standing. The field is required because a determination that led among three near-equals is a different claim from one that was clearly ahead, and the buyer opening a sourcing action deserves to know which she has. The contract's worked example looks like this:

```yaml
competing_candidates:
  - "Tool wear on cell B, ranked second. Supported by the tool-change interval; contradicted by the same tooling running 4402 in spec that week."
  - "Operator print revision, ranked third. No evidence of uncontrolled prints in circulation."
```